`Entry declares version "<a>" but <path>/plugin.json says "<b>"` is a warning from `claude plugin validate` in Claude Code. It appears when the `version` in a marketplace entry differs from the version in the plugin's own manifest, for entries whose `source` is a local path. The manifest, `plugin.json`, is authoritative at install time, so the fix is to change the marketplace entry until it matches that file.